Session transcripts in Claude Managed Agents (beta) are persistent. A session is where Claude uses built-in tools such as `bash` and `edit`, and it is a stateful resource, so its transcript remains in storage until the developer deletes it. Managed Agents is also not eligible for zero data retention (ZDR), apart from self-hosted Managed Agents under Legacy ZDR.